**`items.retrieve` and `to_json()` in the Anthropic Python SDK**

`items.retrieve`, under `client.beta.compliance.review`, takes the `item_id` of a message flagged in a Safety Case and returns that message. Calling `to_json()` on the result gives it as JSON. The method belongs to the Safety Cases API, a beta part of the Compliance API.

```python
import anthropic

client = anthropic.Anthropic()

item = client.beta.compliance.review.items.retrieve("msg_01XFDUDYJgAACzvnptvVoYEL")

print(item.to_json())
```

On Claude Platform, the SDK gets its `flagged_messages:read` token from your sign-in or federation settings.